A developer who maintains part of the Model Context Protocol (MCP) project has drafted a change to how the project makes its decisions, and she wonders whether she can put it forward for a vote under her own name.

Unless she is a Lead Maintainer, she cannot. SEP-2085 (created 2025-12-05, Final status) says that amendments to MCP's governance structure may only be proposed by Lead Maintainers. The proposal weighed letting any maintainer propose amendments and did not adopt that, because it could lead to governance instability. Restricting proposals to Lead Maintainers was chosen to balance stability with the ability to evolve.

Her idea would therefore have to be proposed by a Lead Maintainer, in writing, with a clear rationale and specific language, and then win approval from two-thirds of all Core Maintainers. SEP-2085 records the design as accepted, without later changes.